The Oxford Economics plugin listing in the Claude marketplace carries a warning: "Only use plugins from developers you trust." The reason given is that Anthropic does not control which tools developers make available. Anthropic also cannot verify that those tools will work as intended or that they won't change.